**Q: My terminal has a white background and the Claude Security scan view came up dark. Is dark just the default, so I need a flag?**

Yes, dark is the default for the `claude-security --tui` full-screen view. Add `--light` for light colors:

```
claude-security --tui --provider anthropic --light
```

The counterpart is `--dark`. When you pass neither, the view is light only if the `COLORFGBG` environment variable names a light background.

One exception applies. With 16 colors or no color, the view uses your terminal's own colors, and `--light` and `--dark` do nothing.